**Fill in the blanks: converting a Python compaction loop to keep-tail compaction**

A standard compaction loop on the Claude API sends the whole history for summarizing and replaces it with the returned message. Keep-tail compaction (beta) preserves the last `KEEP_TURNS` turns verbatim instead. Complete this Python SDK fragment, which runs after each reply. `turn` counts from 1 through a list named `QUESTIONS`.

```python
conversation_tokens = response.usage.input_tokens + ___A___
if conversation_tokens > COMPACT_AT_TOKENS and ___B___ < turn < len(QUESTIONS):
    split = -2 * KEEP_TURNS
    older, recent = history[:split], history[split:]
    summary = client.beta.messages.create(
        model="claude-opus-5-6",
        max_tokens=16000,
        system=SYSTEM,
        betas=["compact-2026-09-04"],
        messages=___C___,
        compaction={"type": "summarize"},
    )
    if summary.stop_reason == ___D___:
        history = [{"role": "assistant", "content": summary.content}, ___E___]
```

**Answers**

**A** is `response.usage.output_tokens`. The reply just received will be part of the next request, so its tokens belong in the size estimate.

**B** is `KEEP_TURNS`. Requiring more turns than the program keeps guarantees that `older` has something in it. The upper bound skips compaction on the final question, and the token comparison must pass too.

**C** is `older`. This is the first of the two essential differences from the standard loop, which would send everything here.

**D** is `"compaction"`. This check carries over from the standard loop untouched. When it fails, the assignment is skipped and `history` stays as it was.

**E** is `*recent`. This is the second essential difference: the returned message is followed by the kept turns rather than standing alone.

Nothing needs rewriting after the swap. Later requests, and the rules for continuing from the summary, are the same as in the standard loop.